**Briefing for website operators: visits from Claude Duet**

**What is visiting.** Claude Duet is an Anthropic agent that does tasks for its users, such as booking things, and keeps running after they close the app. Each user's Claude Duet browser runs in a dedicated cloud virtual machine of its own. That machine is separate from the model and from the cloud computers on which the agent does its work. The agent controls the browser solely through a fixed command set: open this page, click here, type this.

**How to recognize it.** Anthropic says Claude Duet is designed to identify itself as an agent. According to its safety post, published October 23, 2026 and updated December 10, 2026, there are two signals:

- Requests sent by Claude Duet's web browser carry a distinct User-Agent header.
- Anthropic publishes the public IP addresses that Claude Duet browses from.

The stated purpose of these signals is to let sites recognize the agent and decide how to treat it.

**What happened before launch.** Anthropic contacted several large websites and offered them the option to prevent Claude Duet from visiting their sites. Some of them chose to do so.

**What may change.** The header and the published addresses describe how identification worked at the time of the post. Anthropic says it will keep refining how Claude Duet identifies itself.